**Q: I set `max_tokens=1000` when calling `claude-haiku-4-5@20251001` on Vertex AI, expecting a 1000-token answer, and got one short sentence back. Isn't that parameter the length I'm asking for?**

No. In the Anthropic Python SDK's `client.messages.create`, `max_tokens` is a safety limit on response length. Treat it as a budget, not a goal. With `max_tokens=1000`, `claude-haiku-4-5@20251001` writes whatever response it thinks is appropriate, makes no attempt to reach 1000 tokens, and stops if it would exceed that number. A short reply is therefore normal. If your message is "What is quantum computing? Answer in one sentence", the 1000-token budget only sets the ceiling and is not a length that the answer is supposed to fill.